Ayumi works with a web-based file manager at an architecture studio, where an item opens on two quick clicks and behaves differently if Shift is held. She needs to see how an automated browser expresses that gesture.

The `double_click` tool in the browser toolset of the Claude platform's beta Messages API performs a double left-click, either at a viewport coordinate or on an element by reference. Its input, `BetaBrowserDoubleClickInput`, has three fields. `target` is a `BetaBrowserClickTarget` saying where to act. `modifiers` is an optional key chord held for the duration of the action, such as "shift", "ctrl+shift" or "cmd+alt". `tab_id` is optional and defaults to the active tab when omitted.

```json
{
  "target": {"type": "ref", "ref": "ref_7"},
  "modifiers": "shift"
}
```

This input double-clicks element `ref_7` in the active tab with Shift held.